**Letting Claude Code edit files without confirming each change**

Confirming every file edit by hand is unnecessary when Claude Code is set to accept them automatically. One permission mode does this for edits and for everyday filesystem commands, with `cp`, `mv`, `touch`, and `mkdir` among the examples, provided the path lies inside the working directory or one of the `additionalDirectories`. That mode is named `acceptEdits`.